**`block_ms` range, default and null value**

`block_ms` takes a number of milliseconds from 1 to 999. It belongs to the work poller, the SDK helper that claims sessions from a self-hosted environment's queue in Claude Managed Agents (beta), and it is named `blockMs` in TypeScript and `BlockMs` in Go. Each poll waits that long for work to arrive and then returns, and the helper starts the next poll automatically. The default is a 999ms long-poll. For a non-blocking check, give it `None` in Python, `null` in TypeScript or `param.Null[int64]()` in Go.